**Linked billing: connection endings that send email**

Linked billing, the Claude Platform beta feature that lets an app bill Claude API usage to a customer's Claude organization, emails the customer for only two of the ways a connection can end. The first is the customer unlinking the app, and that email doesn't name who unlinked it. The second is the app's back end ending the connection through the API. In both cases, Anthropic addresses the email to the customer's Admin and Billing members.